A solar installation company wants an assistant that checks permit status on county websites, none of which offers a programmatic interface. The developer's design sketch puts the assistant on Managed Agents and has it operate a web browser through Anthropic's Python SDK.

Those two choices don't combine. The browser and computer use SDK toolsets, which are Python and TypeScript SDK classes that connect Claude to a browser or a desktop, are not available on Managed Agents. Every platform that supports the toolsets does so through the Messages API, with beta status.

The permit checker therefore belongs on the Messages API. The developer supplies a driver (the code that operates the browser), passes the browser toolset instance in `tools`, and lets the SDK's tool runner, `client.beta.messages.tool_runner` in Python, run the agentic loop with a supported model such as Claude Opus 5.5.